The financial-analyst agent is where the sample Q2 2024 financial forecast in Anthropic's claude-cookbooks repository sends readers who want more. That report, part of the Chief of Staff agent example for the Claude Agent SDK, covers the made-up company TechStart Inc and ends with a short italic footer. The footer's final sentence reads: "For detailed analysis or specific scenarios, consult with the financial-analyst agent."